# Code Review: Redirect Handling in an MCP Authorization Flow

This review covers two plain Python helpers, measured against the Model Context Protocol (MCP) authorization specification, version 2026-07-28. A redirect URI is the address to which the authorization server sends the user agent during the flow.

```python
# authorization server
def redirect_allowed(uri, registered):
    return any(uri.startswith(r) for r in registered)

# MCP client
def accept_result(returned_state, original_state):
    return returned_state is None or returned_state == original_state
```

**Prefix matching has to go.** Attackers craft malicious redirect URIs to send users to phishing sites, an attack known as open redirection. Authorization servers MUST validate exact redirect URIs against pre-registered values, and MCP clients MUST have theirs registered. The fix is `return uri in registered`.

**A missing state should not pass.** MCP clients SHOULD use and verify state parameters in the authorization code flow. They should discard a result that omits the state as well as one whose state differs from the original. The fix is `return returned_state is not None and returned_state == original_state`.

**Check what gets registered.** OAuth 2.1 Section 1.5, "Communication Security," is mandatory in MCP. Each redirect URI MUST either be `localhost` or use HTTPS, so a value such as `http://app.example.com/callback` does not belong in `registered`. All authorization server endpoints MUST be served over HTTPS too.

**Trust is not considered anywhere.** The authorization server MUST take precautions against sending user agents to untrusted URIs, following OAuth 2.1 Section 7.12.2. It SHOULD redirect automatically only when it trusts the URI. For one that it does not trust, it MAY inform the user and rely on the user to make the correct decision.